**Turning on workflow planning from an SDK app**

Wei is building an internal engineering tool on the Agent SDK. He wants the tool to switch on automatic workflow planning from his program, and his current workaround is asking users to edit a settings file by hand.

The behavior he wants is ultracode, the Claude Code feature in which Claude plans a workflow for each substantive task instead of waiting to be asked. It is controlled by the Boolean settings key `ultracode`. Besides settings files, an Agent SDK `apply_flag_settings` control request also accepts that key, so Wei's tool can supply it that way, with `true` for on.

The usual conditions remain: Claude plans workflows only when dynamic workflows are enabled for the user and the model supports `xhigh` effort. In Claude Code v2.1.284 or later, the key leaves the session's effort level unchanged.